A software company's help-desk agent needs two internal MCP servers, one for documentation and one for search. Both run as Services on a managed Kubernetes distribution, and the developer notices that their addresses fall outside the standard private ranges.

The Anthropic Helm chart for MCP tunnels (research preview on Claude Platform) lists servers under `gateway.config.routes`, which maps each route name to an upstream MCP server URL:

```yaml
gateway:
  config:
    routes:
      docs: http://docs-mcp.internal:8080
      search: http://search-mcp.internal:8080
```

Claude then reaches them at `docs.<your-tunnel-domain>` and `search.<your-tunnel-domain>`.

The unusual addresses need one more setting. Certain managed Kubernetes distributions allocate the Service CIDR, the address range for Services, outside the standard private ranges. When routes on such a cluster target in-cluster Services, she adds `gateway.config.upstream.allowed_ips` to `values.yaml` for the proxy's upstream IP validation. This holds for both programmatic access and manual provisioning.